The Query Routing Playbook is a reference file, `query-routing-playbook.md`, that belongs to the `zoom-general` skill in the partner-built Zoom plugin in Anthropic's knowledge-work-plugins GitHub repository. Its opening instruction tells Claude to use `zoom-general` as the routing and orchestration layer. The second instruction sets a boundary: "Do not implement product-specific logic in `zoom-general` if a specialized skill exists." Under this arrangement, `zoom-general` decides which skills a developer's query needs, while skills such as `zoom-oauth` or `zoom-rest-api` carry the product-specific work.